**Q: We've got several agents working on one repo in an agent teams setup. What goes wrong when they share it?**

A: Two teammates may edit the same file or make incompatible changes. In the agent teams pattern, a coordinator spawns long-lived worker agents (teammates) that work autonomously. Anthropic's April 10, 2026 post "Multi-agent coordination patterns" names two weak points of that design: teammates must be independent, since they can't easily share intermediate findings, and completion is harder to detect. The post warns that shared resources compound both problems, whether the resource is a codebase, a database or a file system. For that reason, Anthropic says the pattern requires careful task partitioning and conflict resolution mechanisms.